# Walkthrough: sizing a paused turn before resubmitting it

Priya's batch of long technical manuals, written by `claude-opus-5-6` on the Claude API, has just ended. One request paused under Resumable Messages (beta) and returned a resumption token. She wants a token count for the turn before she continues it in another Message Batch.

**Counting.** The token counting endpoint accepts `resumption`, so she includes it in the call:

```json
"resumption": { "type": "enabled", "token": "Er0BCkYIBxgC..." }
```

The number that comes back includes the block that was still incomplete at the pause. The call doesn't spend the resumption token, which remains usable afterward.

**Watching the clock.** She keeps this step short. The token's 24 hours began when the paused response completed, which may have been long before the batch ended, so little time could be left. Her deadline is the creation of the new batch, since the token needs to be valid only at that point.

**Building the request.** The resuming request carries the same `resumption` object with the token. Its last message is a single `assistant` message containing the `content` blocks (`Content` in C# and Go) from all responses in the turn so far, because Claude needs that earlier output to go on. Had the turn paused before any block was complete, she would leave this message out. She doesn't stream the request, as batches have no streaming support.

**Creating the batch.** The follow-up batch needs the `resumption-2026-10-08` beta header, exactly as the first one did. The header is sent when each batch is created. In the SDK, she uses the beta batch methods.